`PairedDelta` is a type in the hillclimb state schema (`hillclimb/v2`), the JSON format that the claude-api skill's eval tooling renders into `report.html`. It summarizes how a variant (one version under evaluation) differs from a reference variant across eval cases.

```ts
{
  mean:  number,
  ci_lo: number, ci_hi: number,
  n:     number,
  significant: boolean,
}
```

The `mean` field is the mean of the per-case values `variant_mean - ref_mean`. The fields `ci_lo` and `ci_hi` are the lower and upper ends of a Wald confidence interval calculated over those per-case deltas.